**agents-md mod: nested files and the read-file state**

The agents-md mod for Claude Code attaches a subdirectory's `AGENTS.md` when a file under that directory is read, but the attached file is not registered in the agent loop's read-file state. Two things follow. After a compaction, the engine does not restore the file among the recently read files, and if the file changes mid-session, the change is not re-announced. To make up for the first, the plugin attaches the file again at the next `Read` under that directory. This applies in modes `claude-md-or-agents-md` and `claude-md-and-agents-md`.